# Troubleshooting: what a server restart does to MCP event polling

**Applies to:** servers and clients that follow the non-normative SDK guidance of SEP-3415, the Events extension for the Model Context Protocol (created 2026-10-05). Code uses its example Python SDK.

**Symptom: poll clients see `truncated: true` after a restart.** The flag means events were skipped. Check whether the event type is emit-only, that is, fed by `server.emit()` with no check function. For such a type, `events/poll` reads from a ring buffer that the SDK SHOULD keep in memory, holding a window of events per event type bounded by time, count or both:

```python
server = MCPServer(
    emit_buffer=EmitBuffer(
        max_age=timedelta(minutes=10),   # how long events are retained
        max_events=10_000,               # cap per event type
    ),
)
```

These settings size the window, but a restart still invalidates the cursors. If the upstream has a durable cursor (a Kafka offset, Stripe `/v1/events`, Kubernetes `resourceVersion` or Gmail `historyId`), the author SHOULD prefer a check function that queries it directly. Poll then survives restarts without gaps, because the MCP cursor is the upstream's own.

**Symptom: `on_subscribe` ran a second time for the same poll subscription.** This is correct behavior. The SDK tracks poll subscriptions in a lease table, which is ephemeral SDK state, not protocol state, and is never persisted. The first poll after a restart counts as first sight, and the hook fires again so that the upstream listener is re-established. Authors SHOULD make `on_subscribe` idempotent.

**Question: must client code handle the gap itself?** The client SDK deals with gaps and `truncated` transparently. It also tracks cursors, removes duplicates by `eventId`, reconnects, selects the delivery mode, and runs poll loops, push streams and webhook refresh cycles.